Worried about losing keys, a technician at a recording studio drafts a plan to move files out of the way before rerunning the installer for a Claude Enterprise MCP tunnel on Docker Compose. The fear is that the run replaces the certificate authority.

The setup component keeps a CA that it finds in `data/`. That directory, inside the deployment directory, is where setup writes both its CA and the proxy's server certificate. For a domain or ID correction, the file to remove is `data/tunnel-domain` on the first host, with setup run immediately afterward.

Keeping the CA has one exception to watch: if an Owner finds its fingerprint revoked under **Certificates** on the correct tunnel, replace the setup-created CA now and record the old fingerprint. Research preview tunnels follow these instructions only on release 3.0.0 or later.